**Decision guide: a Zoom integration is failing on authentication**

This guide follows the advice of `/setup-zoom-oauth`, a slash workflow implemented as a skill in the partner-built Zoom plugin in Anthropic's knowledge-work-plugins GitHub repository. The skill exists to help implement Zoom authentication correctly.

**Does the problem belong to this skill?** It does if the task is setting up app credentials, choosing an OAuth grant, requesting scopes, handling token refresh, or debugging an auth failure. Those are the five uses the skill's description names.

**Has the app configuration been checked?** If not, check it before going further. The skill lists treating auth failures as API failures, without looking at app configuration first, as a common mistake. A failed request that involves authentication should send the developer to the configuration before the API itself is blamed.

**Does the integration handle refresh tokens and the token lifecycle at all?** A refresh token is what an app presents to get a new access token. The skill warns that developers commonly forget refresh-token behavior and token lifecycle handling, so an integration with no plan for them has made one of the listed mistakes.

**Which refresh token does the app keep after a refresh succeeds?** If it keeps the old one, that is another mistake the skill calls out by name. After a successful refresh, the newly returned refresh token is the one to store, and the old token should not be reused.